`unreadable_flagged` is the `reading_basis` value that the claude-for-manufacturing plugin's intake form contract assigns to a spec that is present but not legible. For such an entry, `nominal` and `tolerance` stay null, and the line goes for human review. The contract offers no fallback label for an estimate: `reading_basis` has no value for a tolerance worked out from the feature type or from what is typical, since working one out that way is not permitted at all.